Priya maintains the GraphQL layer of an online bookshop, and most of her stack comes from Apollo. She writes code with Claude Code and wonders whether there is an add-on aimed at the Apollo tools she uses every day.

The Claude plugin marketplace lists one called Apollo Skills. Its tagline reads "Agent skills for AI coding agents working with Apollo GraphQL tools and technologies", and its description presents it as Apollo GraphQL agent skills for Claude Code. That matches Priya's setup on both sides: her coding agent is Claude Code, and her tools are Apollo's.

She can find the listing at https://claude.com/marketplace/plugins/apollo-skills. The page offers an install option and a "View source" link to the plugin's source, so she can read what the plugin contains before adding it.